Recovering Zoom cloud recordings calls for one of two granular OAuth scopes, depending on whether the operation covers one recording or a meeting's recordings. The Zoom plugin's granular scopes reference, in Anthropic's knowledge-work-plugins repository, gives `cloud_recording:update:recover_single_recording` for the single-recording case and `cloud_recording:update:recover_meeting_recordings` for the meeting case. Either name may also carry an `:admin` or `:master` ending, for example `cloud_recording:update:recover_meeting_recordings:admin`.